**Month-end runbook: tag costs and untagged usage (Claude Enterprise, Python SDK)**

This procedure uses the Usage and Cost Analytics API with chat and session tags, which label chats and Claude Code and Cowork sessions outside claude.ai projects. The reports are in beta for eligible Claude Enterprise organizations.

**Step 1: confirm the inputs.** You need what a report by project tag needs, namely access, a tag key and an Analytics API key. You do not need any tagged projects. Put the Analytics API key in `ANTHROPIC_API_KEY`.

**Step 2: pull the month.** For December 2026, with `cost_code` as the tag key:

```python
import anthropic

client = anthropic.Anthropic()

rows = client.beta.organization.analytics.cost.list(
    starting_at="2026-12-01T00:00:00Z",
    ending_at="2027-01-01T00:00:00Z",
    group_by=["tags.claude_apps[cost_code]"],
    limit=1000,
)

for row in rows:
    value = (row.group.tags or {}).get("claude_apps", {}).get("cost_code")
    print(value, row.cost.amount, "cents")
```

The output covers projects, chats and sessions together, and `row.cost.amount` is a figure in cents.

**Step 3: find who has untagged usage.** Start from the same request, swap the tag grouping for `actor`, and add a `claude_apps` filter whose value is empty. As a URL parameter, the filter is `tags[claude_apps][cost_code][]=`. The result shows who has usage with no tag value.

**Step 4: pause before extending the query.** If someone asks for a different date range or one more dimension, check the limits on grouping by `tags.claude_apps` first. Also review the considerations for a report by project tag, since they apply to this report as well.